Does every Anthropic Terraform configuration name an organization? It does not. Among the beta provider's targets, only the Claude API requires that setting. Claude Platform on AWS (`platform = "aws"`) and Claude Models on Google Cloud, Anthropic managed (`platform = "google_cloud"`), reject it outright. A block for Claude Managed Agents on Amazon Bedrock (`platform = "bedrock"`) omits it. The setting in question is the provider block's `organization_id`.